Someone who dispatches background Claude Code sessions for several projects may want to see only the rows that belong to one of them. Agent view, the research-preview screen for dispatching and watching those sessions, can be narrowed that way at launch. Claude Code v2.1.141 added the option: passing `--cwd` to `claude agents` limits the list to a single project.